Anthropic's guide "The AI Investment Firm" describes how firms hand work over to Claude: they do it in stages. The trigger for advancing is evidence from evals (evaluations). Once the evals indicate that the agent's work has met the standard set by the owner, that process moves to the next stage.